**The `fast-mode-2026-02-01` beta header**

`fast-mode-2026-02-01` is the beta header that Claude Opus 5 uses for fast mode, which is in research preview on that model. Claude Fable 5.2 doesn't need it for Messages API requests on the Claude API, and requests that still send it keep working. The `speed: "fast"` setting needs more care during migration. Keep it only if fast mode is available for the model you move to, and re-baseline cost against fast mode prices if you do. In Claude Managed Agents, remove `speed: "fast"`.